An MCP tool result that looks cut off in a session on a self-hosted Claude Managed Agents server may have passed the per-result byte limit. Sessions retain each result only up to that limit, and the remainder is discarded. You control it with `mcp.max_result_bytes`, which starts at `8388608` (8 MiB) and can go as low as `1024`. Refusal is a different outcome: a response larger than 8 MiB is rejected regardless of how high the setting is.